At Leila's company, outbound model traffic passes through an internal gateway. She set `ANTHROPIC_BASE_URL` to the gateway's address, yet her Python app, which calls Claude through Google Cloud, ignores the setting and keeps using the address it builds for itself.

`AnthropicGoogleCloud` in the Anthropic Python SDK never reads `ANTHROPIC_BASE_URL`. Its own override is the `base_url` argument, or the environment variable `ANTHROPIC_GOOGLE_CLOUD_BASE_URL`. Either one replaces the derived gateway URL for every route.

```python
from anthropic import AnthropicGoogleCloud

client = AnthropicGoogleCloud(base_url="https://gateway.example.com")
```

The `project`, `location` and `workspace_id` settings are required only when the client derives the URL, so Leila's override removes those requirements. Authentication with Google credentials is a separate matter. Token attachment is skipped only with `skip_auth=True`, which is meant for pre-authenticated proxies.